Writing IAM policies is the job of the cloud administrator at a concert ticketing company that uses Claude Platform on AWS. A colleague asks him for exactly the permissions needed to see when Anthropic personnel viewed the company's prompts and responses.

Access Transparency produces those events, and the Compliance API Activity Feed delivers them. On Claude Platform on AWS, the colleague follows this path:

1. From the AWS Console, sign in to the Claude Console with the Admin role.
2. On the Compliance page (platform.claude.com/data-controls/compliance), turn on the **Compliance API** toggle.
3. Read the feed.

The IAM policy must allow two actions. `UpdateComplianceSettings` is required for the toggle, and `ListComplianceActivities` is required for the feed. The administrator can grant them in his own policy or use the `AnthropicFullAccess` policy, which includes both.